People click on a boutique hotel's Google search ads and then leave without booking. The hotel's copywriter wonders whether the ad wording fails to match what travelers searched for, or whether the trouble starts on the page they reach afterwards. She also needs fresh ad ideas by Friday.

All three concerns fall under `google-ads-creative-landing-pages`, one of the skills in the Google Ads Optimizer plugin that Automations.app offers in the Claude marketplace. The skill reviews Google Ads Search ad relevance, drafts responsive search ad concepts, and diagnoses post-click friction, meaning obstacles that visitors meet after clicking the ad.

For the copywriter, the relevance review speaks to the wording question and the friction diagnosis speaks to the landing page question. What the skill drafts are concepts for responsive search ads, which gives her starting material for Friday.